**What permissions should I ask for on an Enterprise Admin API key? One tool just reports our Claude IP allowlist, and another one edits it.**

For the beta IP allowlist Admin API in a Claude Enterprise organization, a key needs one of three scopes:

| Scope | Access |
| --- | --- |
| `read:ip_allowlist` | Reads the list |
| `write:ip_allowlist` | Reads the list and replaces it |
| `read:org_audit` | Reads the list plus other organization data |

Request `read:ip_allowlist` for the reporting tool. The editing tool needs `write:ip_allowlist`, and since that scope includes reading, it doesn't need a second scope to fetch the current list before a write. A key holding `read:org_audit` can already view the allowlist, though it can't replace it.